**Q: We're rolling out Claude Enterprise and my checklist has a step called "Governance." What does that actually cover?**

Governance is the third of five decisions in a Claude Enterprise deployment, and it comes after you have decided what Claude can reach. Its subject is the customizations that change how Claude works for your members. There are three types: skills and plugins (packaged workflows and bundles of them), projects (workspaces with persistent context and files), and organization instructions (always-on guidance that your organization gives Claude). They are grouped together because each raises the same question at a different layer: how much of what one member sets up can reach other members? Your answer becomes your posture, the organization's rule for who may create, share, and scale customizations.